**`BetaClaudeCodeRBACGroupDefaultManagedSettings`**

`BetaClaudeCodeRBACGroupDefaultManagedSettings` is the object returned by `POST /v1/organizations/claude_code/managed_settings/rbac_group_default`, which updates the default Claude Code managed settings in the Claude Code Managed Settings API (beta, Claude Enterprise organizations only). The example 200 response shows `settings`, a `type` of `"claude_code_rbac_group_default_managed_settings"`, and an `updated_at` timestamp.

```json
{
  "settings": {
    "foo": "bar"
  },
  "type": "claude_code_rbac_group_default_managed_settings",
  "updated_at": "2019-12-27T18:11:19.117Z"
}
```